**Q: Telemetry variables are set and the endpoint URL is correct, yet my Claude Code cloud sessions never hit the collector. Is there a server-managed setting to open up the domain?**

There isn't one: no server-managed setting adds domains to a cloud environment's network allowlist. Claude Code sends its OpenTelemetry export over the session's own network, so whether traffic gets to the host named in `OTEL_EXPORTER_OTLP_ENDPOINT` is decided by the network access level chosen for that Anthropic-hosted environment. If that level doesn't let sessions reach the collector's domain, add the domain to the environment's allowlist yourself. Afterward, start a new session, because the export in a running session doesn't pick up the allowlist change.